**Which key types does workspace-level access unlock on Claude Platform? Short list, please.**

Two: personal keys and legacy workspace keys. A member can create both in their workspace when they hold the Workspace Limited Developer, Workspace Developer or Workspace Admin role there.

The Claude Code workspace, which Anthropic creates automatically when a member first signs in to Claude Code with a Claude Console account, is the exception. Claude Code mints a per-user key there at sign-in, and keys can't be created in it manually from the Console. Service account keys, default workspace keys and organization-scoped keys depend on the member's organization role instead.